A hobbyist's recipe tool stops mid-call to ask how many servings the user wants. It worked on her laptop, but after she deployed several copies behind a load balancer, the setup stopped working reliably.

Model Context Protocol (MCP) proposal SEP-2322, Multi Round-Trip Requests (created 2026-02-03, status Final), describes the cause. At that time, many MCP SDKs handled elicitation, a server asking the user for information through the client, in an in-line but async fashion. The server waited for the elicitation response and only then sent the tool call response on the original SSE stream. That works for servers that are a single process or can ensure sticky routing of requests.

For her stateless tool, the proposal's replacement is to return `inputRequests` and let the client retry with `inputResponses`. The proposal is a historical record, and the current MCP specification gives the authoritative requirements.